**Q: What's this `svac_` string I got back after creating a service account on the Claude API?**

That is the service account's ID. The `id` field of a `ServiceAccount` object is a tagged ID, and for service accounts the tag is the prefix `svac_`:

```json
{
  "id": "svac_01SDCCSbTxrXDpWc1phhtcfK",
  "name": "ci-deploy-bot",
  "type": "service_account"
}
```

The snippet shows three fields of the response from Create Service Account (`POST /v1/organizations/service_accounts`). The `id` is separate from `name`, which is the slug that the admin chooses. You may also see the `svac_` prefix in fields such as `created_by_actor_id`, whose values are tagged `user_` or `svac_`.